**Merge organizations**, the claude.ai section used to link a Claude Enterprise organization and a Claude Console organization under a shared parent, has two prerequisites and two exclusions. It appears only when the organization has a parent organization and a verified domain, and the domain is verified in the **Verify your domain(s)** step of single sign-on (SSO) setup. It stays hidden for hybrid deployments and when the parent organization is enrolled in Centralized Management.